Months ago, a logistics company chose a short list of its own tools whose output its shipment-tracking agent may take links from. A newly hired infrastructure engineer has been asked to confirm what that list contains today.

The `anthropic_beta_agents` data source in the Anthropic Terraform provider, currently a public beta, exposes it as a read-only list:

```
items.tools.agent_toolset_20260401.configs.web_fetch.url_sources.client_tool_results.only.tools
```

These are the tools whose results contribute URLs that `web_fetch` may fetch. The engineer can expect between 1 and 128 entries, with no two sharing a name. Zero entries is not a valid state, because an empty list is rejected. A configuration meant to allow no tool's results uses "none" instead, which appears beside `only` under `client_tool_results`.